# How to add a REVIEW.md for Claude Code's Code Review

These steps give Code Review, Claude Code's pull request reviewer, a set of review-only instructions. The example quiets two common sources of noise: too many 🟡 Nit comments, and comments on things nobody needs reviewed.

**1. Create `REVIEW.md` at the repository root.** Write it in freeform Markdown:

```markdown
# Review instructions

## Cap the nits

Report at most five Nits per review.

## Do not report

- Anything CI already enforces: lint, formatting, type errors
- Generated files under `src/gen/` and any `*.lock` file
```

The cap limits how many Nit comments a single review posts, which keeps the review actionable. The skip list can name both paths and categories of finding. Generated code, lockfiles and vendored dependencies are common candidates, as is whatever CI already enforces, such as linting or spellcheck. A path that deserves some review but not full scrutiny can get a higher bar instead of a skip, for example "in `scripts/`, only report if near-certain and severe."

**2. Merge the file.**

**3. Protect the default branch.** Some `REVIEW.md` instructions need the root file on a protected default branch, so treat this step as part of the setup.

Expect the file to change what a review finds and reports. The format of the review stays the same whatever `REVIEW.md` says.

The root file also shapes local reviews: the `/code-review` command follows it in Claude Code v2.1.333 or later.